Batch processing supports one Claude Platform API and leaves out another. Support covers the Messages API: its requests can be grouped into a message batch, run asynchronously, and billed at half the standard price. For Managed Agents, batch processing is not available. The Messages API support holds for all models on the Claude API, Claude Platform on AWS, and Claude Models on Google Cloud (Anthropic managed).